Pull request monitoring in the Code tab of the Claude Desktop app shows a session's pull request with the status of its CI checks after you open it. It has a prerequisite: the GitHub CLI, whose command is `gh`, must be installed on your machine and authenticated there. Installation alone doesn't meet the requirement.